Suppose an application written in C# stores the string `claude-opus-5-6` in its settings and wants to look up that exact model on the Claude API. Paging through the whole model list is unnecessary, because the Models API offers a lookup by ID. In the Anthropic C# SDK that lookup is `client.Models.Retrieve`, which takes the stored ID:

```csharp
var one = await client.Models.Retrieve("claude-opus-5-6");
```